**My app streams long Claude API replies on a train with patchy signal. `anthropic.APIConnectionError` handles any network loss, so I'm safe mid-reply too, aren't I?**

Don't count on it. In the Python SDK, `anthropic.APIConnectionError` is the branch for errors with no response, such as a network failure or a timeout. A connection that drops while a stream is already underway is a separate case, and that branch might miss the error it produces.

Your handler for stream error events isn't the answer either. An error event is something the API sends through the stream, and none arrives when the connection is lost. Look up which type is raised for a mid-stream drop in the SDK error types reference, and add a branch for it. Continuing the interrupted response is covered under error recovery for streaming.